**Java newbie here. My `Book` class becomes a JSON schema for Claude's structured outputs, but a name like `publicationYear` is ambiguous for reprints. Where can I put a short explanation?**

Use Jackson annotations, which the Claude Java SDK reads while it derives the schema. `@JsonPropertyDescription` attaches a description to one field or getter method. `@JsonClassDescription` does the same for the class as a whole. You import both from the `com.fasterxml.jackson.annotation` package.

```java
import com.fasterxml.jackson.annotation.JsonClassDescription;
import com.fasterxml.jackson.annotation.JsonPropertyDescription;

@JsonClassDescription("The details of one published book")
static class Book {

    public String title;

    @JsonPropertyDescription("The year in which the book was first published.")
    public int publicationYear;
}
```

Descriptions are added only where you want them. In this example `title` has none and is still part of the schema because it's `public`.